**Q: My primary outcome is the share of patients who respond to treatment. How would the clinical-trial-protocol skill categorize that when sizing the trial?**

A response rate counts as a binary endpoint. For sample size calculation, Step 4 of the clinical-trial-protocol skill in Anthropic's life-sciences repository sorts the primary endpoint into one of three types:

- Continuous covers a mean change or score change, for example "Mean change from baseline in systolic blood pressure".
- Binary covers a proportion, success rate or response rate, for example "Proportion of participants achieving treatment success".
- Time-to-event covers survival or time to progression.

On the third type, the skill notes that it is not commonly used as a primary endpoint in Phase 2/3 trials, but that it is possible.